The `read:analytics` scope enables cross-organization reporting for Claude organizations that use Centralized Management. When an API key with this scope is created at the parent organization level, it can read usage and cost across the parent's child organizations in one report. That report is retrieved through the Usage and Cost Analytics API, which is in beta.